2,555 days, roughly 7 years, is how long Safety Case files other than summaries last before expiring, and that group includes your team's responses. An earlier version of one is held for another 2,555 days once it is no longer current. The short period is 28 days, for Transcripts and Safety Case summaries, with earlier versions deleted 3 days after that. Both schedules come from the lifecycle rules on an Amazon S3 bucket used for customer-owned storage in the Enterprise Frontier Safeguards beta.